**Catching runaway tasks without cutting off healthy ones**

A call that stalls, a reply that runs on, or a loop that keeps looking things up can leave a user of a Claude API agent waiting far longer than normal. A limit for these cases is set higher than ordinary tasks require, so normal work never reaches it. When the limit does trigger, the user needs a planned outcome: show a partial answer, try again, or hand the task off. Limits enforced this way, from outside the model, are called stops, and they include a timeout, a turn cap and `max_tokens`.